Inside the `mcp-proxy` container of the Claude Platform MCP tunnels quickstart (research preview), settings are read from `/etc/mcp-gateway/config.yaml`. They give the listen address (`listen_addr: ":8080"`), the tunnel's domain (`tunnel_domain`), the certificate and key under `tls` (`cert_file: /data/tls.crt`, `key_file: /data/tls.key`), and a single entry under `routes`, `echo: http://hello-mcp:9000`. A read-only volume supplies that path from the host:

```yaml
volumes:
  - ./config/mcp-proxy.yaml:/etc/mcp-gateway/config.yaml:ro
```

The file that a developer writes is therefore `config/mcp-proxy.yaml`.